Ngozi turns review findings into tickets for her team. For each proposed fix to a skill that lost a blind comparison, she wants an urgency label, a type, the change itself, and what it should accomplish.

Those four items match the fields of each entry in `improvement_suggestions`, an array in the JSON that the skill-creator plugin's Post-hoc Analyzer agent writes. The fields are `priority`, `category`, `suggestion` and `expected_impact`. One sample from the template:

```json
{
  "priority": "high",
  "category": "tools",
  "suggestion": "Add validate_output.py script similar to winner skill's validation approach",
  "expected_impact": "Would catch formatting errors before final output"
}
```

The template's sample entries use priorities such as "high" and "medium" and categories such as "instructions", "tools" and "error_handling". Ngozi can sort her tickets by `priority` and group them by `category`.